For AD FS to accept a user's Windows sign-in from Claude Desktop, every device needs the federation service address (for example `https://adfs.example.com`) in its Local intranet zone, which the **Site to Zone Assignment List** Group Policy setting controls. A change on the AD FS server is needed as well. The managed MCP server's entry points at AD FS through an **Authorization server** address ending in `/adfs`, or through **Authorization URL** plus **Token URL**. These steps set up the **Auto-connect** switch, available in Claude Desktop 20.10192.0 or later.